Zoom webhook events that arrive out of order should be accepted by the app that processes them, says the partner-built Zoom plugin in the anthropics/knowledge-work-plugins repository. Accepting such events does not mean that every one must change the meeting's state: stale writes are to be rejected, with the qualifier "when necessary". The plugin's guide "Meeting + Webhooks + OAuth Refresh Orchestration", which covers creating a meeting, handling webhook updates and refreshing OAuth tokens in one solution, pairs these two behaviors with a value that the processor keeps, named `last_event_ts`.